# Design note: results, images and coordinate spaces in a desktop driver

**Scope.** This note covers a driver for the beta `computer_toolset_20260801` in the Anthropic Python SDK, written as a subclass of `BetaAbstractComputerToolset20260801`.

**Method shape.** Every tool method receives a `BetaToolsetCallContext` and a parsed `input` of the matching `BetaComputer<Tool>Input` type from `anthropic.types.beta`. We treat that type's docstring as the contract for the tool.

```py
def screenshot(self, context: BetaToolsetCallContext, input: BetaComputerScreenshotInput) -> BetaScreenshotResult:
    return BetaScreenshotResult(data=self.backend.png_base64())
```

**Return values.**

| Tool | Returns |
|---|---|
| `screenshot`, `zoom` | `BetaScreenshotResult` |
| `cursor_position` | `BetaComputerCursorPositionResult` |
| All others | Nothing, or one line of text for the model |

**Image size is our responsibility.** The SDK does no resizing, and the API refuses an image that exceeds the model's image limits. Any downscaling therefore happens in the driver or its backend. `zoom` takes a separate path: it captures the requested region at display resolution and does not cut it out of the scaled screenshot.

**One coordinate space faces the model.** Three pixel spaces exist: the display, the full screenshot and a `zoom` image. Coordinates sent by the model are always in the second. The driver has three obligations as a result:

1. Scale incoming coordinates from screenshot pixels to display pixels.
2. Convert the pointer position back to screenshot pixels for `cursor_position`, rounding to `int`.
3. Hold the capture size constant for the session.

**Illustration.** Suppose a 2560×1440 display is captured at 1280×720. A `left_click` at `[640, 360]` becomes display pixel (1280, 720), even if the previous action was a `zoom`. A pointer resting at display pixel (500, 300) is reported as (250, 150).